Changing only Claude's effort level mid-conversation, a beta capability of the Claude Messages API, comes with looser placement than adding instructions: the change may follow a turn of any kind, provided it is added after all previously sent messages. That freedom disappears when a system message carrying content sits adjacent, because the API evaluates back-to-back `system` messages as a group and applies the stricter content placement rule. The message in question is a `role: "system"` entry with empty `content` that sets `output_config.effort`.